**Which MCP redirects Claude Code still follows**

Elena moved her company's ticketing connector to a new address, and her server answers the old address with an HTTP redirect. She heard that Claude Code stopped following some redirects and wants to know whether her forwarding is affected.

Claude Code 2.1.299 (October 14, 2026) made two changes for MCP (Model Context Protocol) traffic:

- Requests to claude.ai's connector proxy and to Anthropic-hosted MCP servers no longer follow HTTP redirects. Redirects by a connector's own server are unaffected.
- MCP requests in cloud and self-hosted runner sessions no longer follow HTTP redirects from the session's MCP proxy.

Elena's redirect comes from the connector's own server, so the first change leaves it alone. The redirects that are no longer followed come from claude.ai's connector proxy, Anthropic-hosted MCP servers or a session's MCP proxy.